A cap on metered spend that an organization has configured on the Claude platform covers exactly one scope and one period. The organization API returns each such cap as an object that is easy to recognize: its unique ID carries the tag `spl_`, as in `spl_...`, and its object type never varies from `spend_limit`. That object is named `SpendLimit` in the Spend Limits reference of the Claude API.